Filling in the secrets file for a restaurant-inventory agent, a developer reaches the line for the process that will execute the agent's commands on her own server. She doesn't know which credential belongs there or where to get it.

A self-hosted environment in Claude Managed Agents (`config.type: "self_hosted"`) is served by a worker, which polls Anthropic's work queue and runs the tools. The worker uses an environment key. She generates it in the Console, on the page of that environment. The key has the form `sk-ant-oat01-...`, and she supplies it as the variable `ANTHROPIC_ENVIRONMENT_KEY`.

A Python worker then reads the variable:

```python
import os

environment_key = os.environ["ANTHROPIC_ENVIRONMENT_KEY"]
```

That value is passed to the client as `AsyncAnthropic(auth_token=environment_key)` and to `EnvironmentWorker` as `environment_key=environment_key`.